**`tool_references` and automatic expansion**

`tool_references` is an array of `tool_reference` objects in a tool search result, each pointing to a tool that Claude discovered. The Claude API expands these pointers into full tool definitions before showing them to Claude, so the developer never expands them. One condition applies: all matching tool definitions must be provided in the request's `tools` parameter. Tool search is available on Claude 4.5 and later models. The array sits in JSON like this:

```json
{
  "type": "tool_search_tool_search_result",
  "tool_references": [{ "type": "tool_reference", "tool_name": "get_weather" }]
}
```